**Quickest way to get a pipeline breakdown out of Windsor.ai for CRM?**

Use /pipeline-report, one of the four slash commands in the Windsor.ai for CRM plugin for Claude. It produces a CRM pipeline report organized by stage, value and owner. The data can come from HubSpot, Salesforce, Pipedrive, GoHighLevel, Zoho or ActiveCampaign. For a multi-step question, such as diagnosing why the pipeline shrank, the same plugin offers an agent named crm-analyst that works across those CRMs.